**Why output usage can exceed the visible reply**

A bill for Claude Opus 5.6 can show more output tokens than the returned text accounts for, and the `max_tokens` allowance can be used up faster than the reply's length suggests. Both come from tokens whose text the Messages API leaves out by default. They're charged as output and consume the limit regardless of being hidden. These are thinking tokens, and dropping to a lower level in `output_config.effort` reduces how many the model uses.

```json
{ "output_config": { "effort": "low" } }
```